Marcus maintains a game studio's asset pipeline, where an agent looks for files by name pattern. He expected an alphabetical list in his log viewer and was puzzled by the order he got.

The `Glob` tool in the TypeScript Agent SDK returns a `GlobOutput`, and the paths matching the glob pattern arrive in `filenames` sorted by modification time. For alphabetical display, Marcus sorts the array in his own code. Four fields are always there: `filenames`, `durationMs`, `numFiles` and `truncated`. Three are optional: `totalMatches` and `countIsComplete` require Claude Code v2.1.191 or later, and `stoppedByMessage` requires Claude Code v2.1.354 or later.

```typescript
type GlobOutput = {
  durationMs: number;
  numFiles: number;
  filenames: string[];
  truncated: boolean;
  stoppedByMessage?: boolean;
  totalMatches?: number;
  countIsComplete?: boolean;
};
```